**Connect token leaked. Can they read our MCP traffic?**

Claude Enterprise MCP tunnel. As far as we know, nothing else was exposed.

**Answer:** Not with that token alone. The connect token authenticates the tunnel client's outbound connection, while your requests are protected by a TLS session from Anthropic to your proxy. Someone holding only the connect token can't read them.

They can divert your requests to a tunnel client of their own, though, and those requests can fail. Follow the leak response, which applies when one kind of token could be exposed.

The situation is worse if a setup token, or the private key of your CA or server certificate, leaked as well. Either one combined with the connect token lets an attacker impersonate your proxy and read requests, which calls for the compromise response.